**The `/setup` entrypoint in a Docker Compose MCP tunnel**

`/setup` is the entrypoint that makes the proxy image act as the setup component of a Claude Enterprise MCP tunnel stack. The Compose service `setup` uses it with the image in `PROXY_IMAGE`, mounts `./data` at `/data`, and belongs to the `setup` profile. The line `<<: *hardening` pulls in security settings shared by all services.

```yaml
  setup:
    <<: *hardening
    image: ${PROXY_IMAGE:?}
    entrypoint: ["/setup"]
    command:
      - init
      - --api-url=https://api.anthropic.com
      - --output=dir:/data
      - --transport=relay
      - --tunnel-id=${TUNNEL_ID:?}
      - --tunnel-domain=${TUNNEL_DOMAIN:?}
      - --skip-token
      - --register-ca
    volumes:
      - ./data:/data
    profiles: ["setup"]
```